Ravi, a site reliability engineer, can see that tools ran on his team's machines, but his dashboards don't show which commands were typed or which servers were called. Claude Code adds that detail to its OpenTelemetry audit events, such as `tool_decision` and `tool_result`, when one environment variable is set:

```bash
export OTEL_LOG_TOOL_DETAILS=1
```

With it, the events gain command strings, server and tool names, and tool input. Before switching it on, Ravi has to check where the events land. The added detail can hold the same sensitive content as the Claude Code session itself, so it should be enabled only when the collector is approved to keep that content. If his collector has no such approval, the variable stays unset.